The lead engineer at an online furniture shop has a long list of reported security weaknesses and only two developers free this week. She wants to know which items an attacker could really use, and afterward whether the patches held. The Horizon3 NodeZero plugin for Claude addresses both questions. According to its Claude marketplace listing, the plugin gives access to exploitability data and proof-of-exploit context. Exploitability is whether a weakness can be used in an attack, and proof of exploit is evidence that it can. The listing says this information helps users "prioritize what actually matters." The sequence it describes has two steps. She first uses the exploitability data and proof-of-exploit context to decide what her developers fix first. Once the fixes are in, she validates them by running verification tests through the same plugin.